**Operations reference: failures of a pinned PAC script in Claude Desktop on 3P**

Setting the managed key `egressProxyPacUrl` makes Claude Desktop on 3P (1.44121.1 or later) choose proxies from a PAC (proxy auto-configuration) script. Below, "agent" means the Claude Code engine and "shell" means the sandboxed environment where its commands run.

**Script unreachable for the app.** The app connects directly, and the agent is given no proxy. Where such a silent fallback can't be tolerated, enforce egress rules at the network layer as well.

**Script unreachable for the shell.** On macOS and Windows the shell fetches its own copy in a separate download at sandbox start. A failed download, or a response that isn't a PAC script (a sign-in page, for instance), leaves the shell connecting directly. No new attempt happens until the next sandbox start, so quit and reopen Claude Desktop on that device after the script becomes reachable.

**Script too slow.** From Claude Desktop 20.24353.0, a wait of more than 2 seconds makes new sessions use a proxy the script previously named for the inference endpoint. Should that proxy block the endpoint, requests fail. With no proxy named yet, the session connects directly. Direct connections can also occur when the script permits `DIRECT` and the proxy accepts no connection.

**Microsoft 365 host misrouted.** If the script sends a host of the local Microsoft 365 connector to a proxy that blocks it or demands a sign-in, users may be unable to sign in to the connector, or Claude may be unable to read some files. Allow the host at the proxy with no sign-in. Alternatively, if the firewall permits direct connections to Microsoft, return `DIRECT` for that host and the Microsoft Graph host, then restart Claude Desktop.